An MCP tunnel, in research preview on Claude Platform, routes traffic to MCP servers in your private network. Clicking **Create tunnel** in the Claude Console provisions the tunnel but establishes no connectivity. Two more pieces are required. The tunnel stack, which is the deployment you run inside your network, has to be running and dialed in with the tunnel token. The tunnel also needs one or more active CA certificates registered on it, because with none it cannot accept connections.